**Q: How do I actually talk to the Data Engineering plugin? What do I type?**

You ask questions and give commands in natural language. The Claude plugin marketplace listing for Data Engineering offers these examples, among others (a DAG is an Apache Airflow pipeline definition, and Cosmos is Astronomer Cosmos, used to bring dbt projects into Airflow):

- "Create a new DAG that ingests data from S3 into Snowflake every hour"
- "Why did my ETL pipeline fail last night?"
- "Trace the upstream lineage of the orders table"
- "Help me migrate this DAG from Airflow 2 to 3"
- "Set up a dbt project with Cosmos in my Airflow environment"

They cover authoring, troubleshooting, lineage, upgrades and dbt setup.